A language-tutoring app built on Claude sometimes gives muddled grammar feedback. The team's workaround is to print every prompt and reply to a log file, then match those lines by timestamp against their traces. They would also like to turn real lessons into test cases.

The Full content mode of OpenTelemetry tracing for the Claude API replaces that log. It is the content mode with the most visibility: spans, the steps recorded in a trace, include model prompts and responses on top of everything that the default Metadata only mode records, such as identifiers, timing, status and token counts.

With the text on the spans, the team can see why a run failed or was slow, read whole conversations, and build evals from real traces. They choose Full content when adding a destination, or use the value `content` when configuring the Anthropic SDK.